A developer building a trade-show planning app is filling in her team's internal inventory of the Claude Platform features it uses. The app uploads venue floor plans once and reuses them whenever an organizer asks Claude about booth layouts. The inventory template has a standard column for HIPAA eligibility, and she needs the right value for this upload step.

The step relies on the Files API, which stores a file and returns a `file_id` that Messages requests cite in a `document`, `image` or `container_upload` block. The Files API is not HIPAA eligible, so she enters "Not eligible" and records `/v1/files` as the applicable endpoint.

HIPAA status is separate from availability. The Files API is stable and works on every model, and her floor-plan feature continues as designed. The neighboring column, zero data retention, gets the same entry: not eligible.